**Coverage of the Zoom plugin's Zoom Docs reference**

The Zoom Docs API reference in the Zoom plugin, part of Anthropic's knowledge-work-plugins repository, inventories 16 endpoint operations. They are spread over 11 path templates (URL patterns such as `/docs/files/{fileId}`) and grouped under 6 tags, the categories that organize the operations. File Management is the largest tag with 5 operations, followed by Collaborator with 4. Export, General Access and Import have 2 operations each, and File Uploads has 1.